**Reviewing a regex that validates project IDs**

*A pull request on our Compliance API client rejects any project ID not matching `^claude_proj_`. Seems sensible to me. Approve?*

Ask for changes, because that check would reject valid projects. Classic projects do have IDs beginning with `claude_proj_`, but projects in the new projects experience (one ongoing conversation that Claude coordinates) begin with `chan_`. The chat, file, and project endpoints that read a project by ID accept either form.

Handle project IDs as opaque strings. If the client needs to know which kind it holds, it should read the `is_coordinated` field rather than the prefix:

| `is_coordinated` | Kind |
| --- | --- |
| `true` | New projects experience |
| `false` | Classic project |

These endpoints are available to Claude Enterprise organizations only.